**How does Claude actually get answers out of Samsara with the MCP plugin? Curious what happens behind the scenes.**

Claude relies on Samsara's tools, which the Samsara MCP plugin makes available once it connects Claude to your Samsara account. With those tools, Claude finds the queries that are available for your particular account and runs them against your live data. It can also work through multi-step tasks; building a weekly report is the example that the plugin's marketplace listing gives. The answers therefore come from queries run on live Samsara data, with no export or spreadsheet needed as the starting point.